Tobias has a coding agent on his workstation that talks to a local MCP server over stdio. He wrote a loop that asks every so often whether anyone has pushed to the repository, and the reaction always lags behind the push.

Push delivery in the Model Context Protocol Events extension suits this setup. Under SEP-3415 (created 2026-10-05, Final), push gives low latency to stdio servers, local agents and HTTP clients able to hold a stream open. The client sends `events/stream`, a long-lived request, and the server delivers events on it as notifications.

The requirement falls on the server, which has to keep a connection per subscription. Scale-to-zero and connection-capped deployments cannot do that, so moving the server to such hosting would mean switching to poll or webhook. Tobias first checks `events/list` to confirm that the event type offers push.